# Keeping an expansion tracker current: the `expansion-update` skill

The employment-legal plugin, published in Anthropic's claude-for-legal repository on GitHub, supports in-house employment law work, and one of its skills, `expansion-update`, deals with international expansion projects that are already under way. Such a project is recorded in an expansion tracker, a file listing the project's items along with their statuses, owners and due dates. The skill is meant for the moment when work has happened since the last session and the tracker has to be brought in line with the current state. It has three jobs: to recalculate what is now unblocked, to flag anything overdue and to surface the next priorities.

The first job follows from dependencies between items. Some items cannot move until another is finished, so the skill instructs Claude, while it applies updates to the tracker, to look at each item that has just been marked `done` and check whether finishing it frees other items. Any item freed in this way is flagged as now actionable.

The second job turns on two conditions together. An item counts as overdue when its due date has passed and its status is still `open` or `in-progress`. The flag names the item, the date it was due and the person who owns it.

The `expansion-update` skill does not hold the full rules behind these checks. The detailed tracker schema, the item-status rules and the dependency logic live in a separate reference skill called `international-expansion`, and `expansion-update` says to load that reference skill before doing substantive work.